The Claude Partner Network reseller program, through which partner companies sell Anthropic's Claude to their customers, launched with nine named partners. In Japan there were five: Classmethod, KDDI iret, NEC Corporation, Nomura Research Institute (NRI) and Serverworks. In Korea there were four: Samsung SDS, LG CNS, Megazone Cloud and SK AX.